`Document` and `Packer` are the `docx` JavaScript library's classes for creating and saving a Word file, as shown in the docx-js.md tutorial of Anthropic's Resume Generator demo. A `Document` takes a `sections` array whose entries hold content in `children`. `Packer` then produces the output: `toBuffer` is used in Node.js, and `toBlob` is used in the browser, followed by download logic.

```javascript
const doc = new Document({ sections: [{ children: [/* content */] }] });
Packer.toBuffer(doc).then(buffer => fs.writeFileSync("doc.docx", buffer)); // Node.js
Packer.toBlob(doc).then(blob => { /* download logic */ }); // Browser
```